Remote Control in Claude Code needs a direct connection to the Anthropic API, and four configurations block it:

* A `CLAUDE_CODE_USE_*` provider variable, such as `CLAUDE_CODE_USE_BEDROCK` for Amazon Bedrock or `CLAUDE_CODE_USE_VERTEX` for Google Cloud's Agent Platform
* `ANTHROPIC_BASE_URL` pointing at a host other than `api.anthropic.com` (before v2.1.196, this didn't block it)
* `ANTHROPIC_UNIX_SOCKET` being set, which sends requests through a local socket
* An enterprise cloud gateway sign-in made through `/login`, which doesn't support Remote Control and has no variable to unset